**Decision guide: which agent, and which runtime, in Claude for commerce**

Two choices come first when you adopt Claude for commerce, Anthropic's open-source blueprint for commerce agents. Its code, setup instructions and safety documentation are at github.com/anthropics/commerce-agents. Treat it as reference code that you fork and adapt. Anthropic does not host it as a service or support it as a product.

**First choice: who talks to the agent?**

- *Customers inside your app.* Take the shopping agent. You implement a single backend interface over your catalog, cart, preferences, order, policy and fulfillment services. Questions about orders, delivery, returns and policies are then answered from your own order and policy systems.
- *People running the store.* Take the merchant agent. Its users can be your operations staff or the sellers on your platform. It has its own backend interface, which reaches analytics, catalog, inventory, pricing and campaign systems.
- *Both groups.* The blueprint contains both agents.

**Second choice: which runtime?**

Each agent has three working implementations, so the runtime does not limit which agent you can use. For the merchant agent, the runtime decides where a person approves a proposed change that is waiting to be applied:

| Runtime | Where a person approves |
| --- | --- |
| Messages API | A button in the merchant portal |
| Claude Agent SDK | A confirmation prompt in the console |
| Claude Managed Agents | An always-ask permission policy on the apply tool |

All three mechanisms sit outside the conversation. An operator who types "approved" in chat has approved nothing, and the change remains unapplied.

Once both choices are made, the blueprint's Claude Code plugin can scaffold the same agent design against your own systems.